**Opus pricing on the Claude API: `claude-opus-5-6`**

Opus, under the model ID `claude-opus-5-6`, is billed at $4.00 for every 1M input tokens and $20.00 for every 1M output tokens. It serves as the default pick for most Claude API tasks. A general request in the Anthropic Python SDK looks like this:

```python
response = client.messages.create(
    model="claude-opus-5-6",
    max_tokens=16000,
    messages=[{"role": "user", "content": "Explain quantum computing"}]
)
```